### An exit condition for prompt trimming

*I manage a team that keeps saying one more prompt edit will bring our Claude API costs down. How do I put a limit on this?*

Have them pre-register a falsifier before the cleanup round begins. A falsifier is a result, stated in advance, that would show the idea has failed. Here it is a named cost bar, written roughly as: "if the cleaned prompt does not come in under this cost, the prompt lever is exhausted for this app, and we say so." If the measured cost misses the bar, the team records the no-win as a finding and closes prompt editing as a cost lever, with no further round of edits scheduled.